**Q: Our MCP servers run behind a load balancer with no shared storage. If a tool call needs several back-and-forth exchanges with the client, how can we carry context between them?**

Model Context Protocol proposal SEP-2322, Multi Round-Trip Requests (created 2026-02-03, status Final), defines a field called `requestState` for this. The server puts its context into `requestState` on an incomplete response, and the client sends it back when it retries, so one logical request can span multiple round trips while the server stores nothing on its side. The proposal names two main uses: rolling upgrades, where a retry lands on a newer server version, and load shedding, where an overloaded instance hands work to another. The SEP is a historical design record, so the current MCP specification holds the authoritative requirements.